Lena maintains a help tool for a farm-equipment dealer. It searches hundreds of repair manuals and hands passages to Claude on Amazon Bedrock, but the passages it finds are often the wrong ones. She isn't sure whether to change how the manuals are split or how they are searched.

The Retrieval Augmented Generation (RAG) module of the Claude Academy course "Claude with Amazon Bedrock" has lessons on both. After an introduction, it covers text chunking strategies, text embeddings, the full RAG flow and implementing that flow. It continues with BM25 lexical search, a multi-search RAG pipeline, reranking results and contextual retrieval, then ends with a quiz. Lena can take "Text chunking strategies" for the splitting question, and "BM25 lexical search", "A multi-search RAG pipeline" and "Reranking results" for the searching question. The course is at academy.claude.com.